**The focused-research prompt for Claude Opus 5.6**

The focused-research prompt is system prompt text that limits excess reading. On some tasks with search or document tools, Claude Opus 5.6 can read more than Claude Opus 5.5 does, sometimes beyond what the task requires. If you observe this in non-coding work, place the text at the start of the system prompt:

```text
Keep each tool output small. Use narrow search terms and print only the few lines or the one section you need. Widen only if the first look misses. The reader sees only your final answer, not your research, so anything you found and left out is lost to them.
```